A wedding-planning tool has a main agent that calls in others for venues, flowers and music. The developer wants a timeline showing when each extra agent joins and when one stops to wait.

In Claude Managed Agents, such an agent works in a multiagent thread, and webhooks (beta, on the Claude API and Claude Platform on AWS) report on these threads. `session.thread_created` fires when a thread opens. That happens when an additional agent called by the session's agent starts work, and also when the session's advisor is being consulted. `session.thread_idled` fires when an agent in a multiagent interaction is waiting for input.

The timeline should expect more entries if the session uses a workflow run. Both events, along with `session.thread_terminated`, fire for each thread of that run as well.